**Cancelling queued messages along with an interrupt**

An interrupt in the TypeScript Agent SDK can leave messages waiting, and its receipt, `SDKControlInterruptResponse`, reports those as `still_queued`. To drop them as well, send the `interrupt` control request with `cancel_queued: true`; they are then cancelled and appear in the receipt's `cancelled` list. This needs Claude Code v2.1.219 or newer, and a CLI that supports it puts `interrupt_cancel_queued_v1` in the `capabilities` array of the init message, `SDKSystemMessage`.

```typescript
import { query } from "@anthropic-ai/claude-agent-sdk";

for await (const message of query({ prompt: "Hello" })) {
  if (message.type === "system" && message.subtype === "init") {
    console.log(message.capabilities?.includes("interrupt_cancel_queued_v1"));
  }
}
```